**Worked example: from token gaps to fiat gaps in TRES Finance reconciliation**

This example follows the arithmetic of the tres-recon-gaps skill in the TRES Finance plugin for Claude Code. The balances and prices are made up for illustration.

TRES Finance defines a reconciliation gap as `calculatedBalance − historicalBalance`. Suppose that an ETH row has a `calculatedBalance` of 12 and a `historicalBalance` of 10. Its gap is +2, and the positive sign says that the ledger has more than on-chain. A USDC row with 4,500 and 5,000 has a gap of −500, so there the ledger has less.

To price these gaps, Claude takes all IDs from the filtered reconciliation results and passes them to the `assetBalance` query, with currency `"usd"` and limit 200. The `id_In` argument expects `[String]`, not `[ID]`.

```graphql
assetBalance(id_In: $ids, limit: $limit, currency: $currency, excludeUnderDelegation: true)
```

The results include `calculatedBalance`, `historicalBalance`, `reconciliation` (the token gap) and `fiatValue`, which holds `value`, `unitPrice` and `fiatCurrency`. For each row the skill computes:

```
fiatGap = reconciliation (token gap) × fiatValue.unitPrice
```

With a token gap of 2 and a unit price of 3,000, the ETH row's fiat gap is +6,000. With a token gap of −500 and a unit price of 1, the USDC row's is −500.

The skill's HTML dashboard groups gaps by asset in collapsible sections and sorts them by absolute net fiat gap, descending. If each asset has only this one row, ETH (6,000) comes above USDC (500). Had the user asked for just these two assets, the toolbar, which offers search, a direction filter and a platform filter, would also show the badge `Filtered: ETH, USDC`.